**If I make a study schedule with the Law Student Plugin, does it stay fixed, or does it change as I practice?**

It changes. In Anthropic's claude-for-legal Law Student Plugin, `/law-student:study-plan` builds or updates a long-term study plan. The plan has phases, arranges subjects by weakness, and includes an adaptive daily schedule drawn from your session history. That history is fed by a second skill, `/law-student:session <subject> <n>`, which runs a focused session of N questions on one subject and then updates the plan with the results. The sessions you complete therefore shape the daily schedule the plan gives you.